A support engineer is building an error log for an application that calls Claude from Ruby, and he wants to tell a rejected key from a rate limit and record the details. In the Anthropic Ruby SDK, `APIStatusError` means the service answered with an error. It carries `url`, `status`, `headers`, `body` and the parsed `type`, which is the body's `error.type`.

The factory method `APIStatusError.for` picks the concrete subclass by HTTP status. The choices are `BadRequestError`, `AuthenticationError`, `PermissionDeniedError`, `NotFoundError`, `ConflictError`, `UnprocessableEntityError`, `RateLimitError` and `InternalServerError`. A status that maps to none of them produces a plain `APIStatusError`. He can branch on the subclass and log the five fields, and since all of these derive from `Anthropic::Errors::Error`, a broader rescue still catches them.